References to reasoning that the user was never shown are one sign that Claude Fable 5's writing has drifted during a long agentic conversation. Chains of arrows, heavy implementation detail and needlessly technical wording are others, and they can appear once tool calls pile up or the working context grows large. Banning brevity everywhere is unnecessary: clipped notes between tool calls may stay, while the closing summary must serve someone who saw none of the intermediate work. A prompt passage that draws this line is a communication-style addendum.